# Upgrade checklist for a Claude apps gateway server

Several Claude apps gateway behaviors depend on the version running on the gateway server. Go through this list before and after an upgrade.

**Database rights.** The gateway migrates its own Postgres schema on upgrade as well as at boot. Confirm that the role used by the `store` block in `gateway.yaml` can still create and alter tables on the target schema.

**v2.1.233 or later: more useful `400` and `413` errors.** For upstreams other than `provider: anthropic`, a rejection in Anthropic's standard error envelope keeps its own wording, for example `prompt is too long`. Claude Platform on AWS, Google Cloud's Agent Platform and Microsoft Foundry send model API rejections in that envelope. A rejection in the provider's own shape becomes a `capability_rejected:` token. If the gateway can't classify it, a `400` reads `upstream rejected the request` and a `413` reads `request too large for this upstream`. Amazon Bedrock's `Input is too long for requested model.` turns into `capability_rejected: prompt_too_long`, a token that makes Claude Code compact automatically just as `prompt is too long` does.

**Claude Code v2.1.274 or later: `store.connect_timeout_seconds`.** This controls the wait for a new Postgres connection, in whole seconds from `1` to `60`, with `5` as the default. A larger value helps when fresh gateway instances time out while connecting.

**Claude Code v2.1.282 or later: `store.readiness_grace_seconds`.** This keeps `/readyz` reporting ready for the given number of seconds after Postgres stops answering. The range is whole numbers from `0` to `3600`, and leaving it out means `0`.